Diego trains new hires and is writing a handout on switching models in Claude Code. Two colleagues give him opposite instructions about whether a switch sticks for future sessions, and he wants to know who is right.

Each of them is describing a different version. In Claude Code 2.1.144, `/model` changed the model for the current session only, and pressing `d` in the model picker set a default for new sessions. Version 2.1.153 reversed that arrangement: `/model` saves the selection as the default for new sessions, matching the IDE, and pressing `s` in the picker switches models for the current session only. Anyone who customized the `modelPicker:setAsDefault` keybinding was told in 2.1.153 to rename it to `modelPicker:thisSessionOnly` in keybindings.json. Diego's handout needs to name the version it describes.